**Output rules of the `data-consolidate` skill**

The `data-consolidate` skill in Anthropic's Claude for Manufacturing plugin tells Claude to print every document it produces in the reply, in full. Saving an additional copy as Word or Excel is fine, but never as `.txt` and never instead of the reply, because a document only on disk has been neither seen nor checked. A record handed to another skill is saved and summarised rather than pasted as raw YAML. The name on an approval is asked for and never taken from the account. These handling rules point to `../../shared/replies.md`.